An events agency uses one ticketing service with a separate account area for each client. Grace, who wrote the team's Claude Code plugin, needs each planner's requests to reach the right client's area.

The plugin-dev toolkit's MCP authentication reference (anthropics/claude-plugins-official) shows two multi-tenancy patterns for Model Context Protocol servers. One sends the workspace in a header filled from an environment variable, next to the Bearer token:

```json
"headers": {
  "Authorization": "Bearer ${API_TOKEN}",
  "X-Workspace-ID": "${WORKSPACE_ID}"
}
```

The other places the variable in the URL:

```json
"url": "https://${TENANT_ID}.api.example.com/mcp"
```

In both patterns the configuration stays the same for everyone, and each user sets their own values:

```bash
export WORKSPACE_ID="my-workspace-123"
export TENANT_ID="my-company"
```